**Are there other budget types on Claude Managed Agents sessions, say a soft warning mode? And what currencies can I pick?**

Neither field gives you a choice. A session budget's `type` is always `"limit"`, a hard spend ceiling that pauses the session when its list cost reaches the cap. `max_list_cost.currency` takes an uppercase ISO-4217 code, but `USD` is the only supported currency. You can hard-code both and vary only the amount, which is an integer string in cents:

```python
budget={
    "type": "limit",
    "max_list_cost": {"amount": "500", "currency": "USD"},
}
```

That object, passed when creating the session with the Python SDK, caps list cost at $5.